# Dos and Don'ts for Automating Responses to Thread Status

These rules are for code that reacts automatically to the session stream of a Claude Managed Agents (beta) multiagent session, where a coordinator and its subagents each run in a thread.

**Do** treat `session.thread_status_rescheduled` as a temporary state. It follows a retryable error and means the thread is rescheduling.

**Don't** wait for a rescheduled event after an unrecoverable error. That case is reported as `session.thread_status_terminated`.

**Don't** mark a job as failed on the terminated event alone. An unrecoverable error is one cause among several. A thread that was archived terminates, and so does an advisor consultation thread once the consultation ends. The advisor is a model that the primary (coordinator) thread can consult mid-turn.

**Do** use the event's `session_thread_id` and `agent_name` to narrow down the cause. Code that archives threads through this endpoint can record the IDs and compare them with later terminated events:

```
POST /v1/sessions/{sid}/threads/{tid}/archive
```

**Don't** assume that all activity ends at the first `stop_reason: budget_reached`. The session budget is shared, yet threads pause at it one by one, and a thread with a request in flight can complete that request after another has already paused.

**Do** track budget pauses per thread. Each one arrives as its own `session.thread_status_idle` event carrying `stop_reason: budget_reached`, so a set of paused thread IDs gives an accurate picture of how far the pause has spread.

**Don't** rank the budget cap first when summarizing the session. If the cap has been reached while some thread is waiting on `requires_action`, the waiting thread outranks the cap at the session level.

**Do** keep error handling and budget handling in separate branches. The first keys on the rescheduled and terminated events, and the second keys on the idle event's `stop_reason`.